# Design note: Claude API access for a worker on an Azure VM Scale Set

**Goal.** A background worker on a VM Scale Set calls the Claude API using Workload Identity Federation (WIF), with a managed identity as its credential.

**Access to gather.** The team needs permission to assign managed identities in the Azure subscription, to create one app registration and service principal in the Microsoft Entra tenant, and to create service accounts, federation issuers, and federation rules in the Claude Console. It also needs the tenant ID, found under **Microsoft Entra ID → Overview → Tenant ID** in the Azure portal.

**Build order.**

1. Register the Claude API audience once for the tenant:

```bash
APP_ID=$(az ad app create --display-name claude-api-federation --query appId -o tsv)
az ad app update --id "$APP_ID" \
  --identifier-uris "api://$APP_ID" \
  --set api.requestedAccessTokenVersion=2
az ad sp create --id "$APP_ID"
```

2. Attach a managed identity to the scale set.
3. On the Anthropic side, register the tenant's Entra issuer, create a service account, and write a federation rule for the token's claims.
4. Exchange tokens at runtime.

**Runtime flow.** VMs and VM Scale Sets obtain tokens from the Azure Instance Metadata Service (IMDS). The worker calls `http://169.254.169.254/metadata/identity/oauth2/token` with `api-version=2018-02-01` and the `Metadata: true` header. It submits the Entra-issued JSON Web Token to `POST /v1/oauth/token`, gets back a short-lived `sk-ant-oat01-...` access token, and calls Claude with that.

**Expected claims.** The v2.0 token has `iss` set to `https://login.microsoftonline.com/<TENANT_ID>/v2.0` and `ver` set to `2.0`. The identity's object ID fills `sub` and `oid`, its client ID fills `azp`, `aud` holds `<APP_ID>`, `tid` holds the tenant ID, and `exp` is present too.

**Rule choice.** The rule matches `oid`, the default, to authorize this single identity. An `azp` match is meant for authorizing all workloads that share an app registration, and for a managed identity it gives the same result as `oid`. A `tid` match is defense in depth, as the issuer URL pins the tenant already.